`allowedPluginMarketplaces` (beta) was updated in Claude Desktop v1.19367.0 (2026-07-07) so that third-party (3P) deployments can deliver it per-user through the bootstrap server. If a bootstrap response omits the key, plugin marketplaces that were provisioned through MDM (mobile device management) are left in place.